**Reading `refused to trade the agent proxy key`**

`refused to trade the agent proxy key` is a message that can appear on the `API:` line of `claude self-hosted-agent-proxy doctor`, the diagnostic command for Claude Code's self-hosted Agent Proxy. The opening part of the message lists several causes, so it doesn't single out yours. Find the text `deleted or different environment:` and go by the reason that follows it.